**Simplest design: reply "running" to every slow call immediately and let the worker check the arguments. Good idea?**

Check first. With async tools on the Claude Messages API, a `"status": "running"` result means the work has started and a final result comes later. Validate the input before that, and answer bad input right away with a final `"status": "failed"` result. A risky tool should also check its approval and its values against your own records at this point. Submit the work only afterward, as Anthropic's Python loop does:

```python
package = tool_input.get("package")
if not isinstance(package, str):
    return {"type": "tool_result", "tool_use_id": tool_use_id,
            "content": "Missing input: package", "status": "failed"}
running[tool_use_id] = executor.submit(run_tests, package)
return {"type": "tool_result", "tool_use_id": tool_use_id,
        "content": f"Started the tests of {package}. They are still running.", "status": "running"}
```

Here `running` maps `tool_use` ids to futures.